**How to Review an Integration Guide Before Upgrading Zoom's React Native Meeting SDK Wrapper**

These steps draw on the React Native Meeting SDK troubleshooting notes in the Zoom partner-built plugin for Claude (anthropics/knowledge-work-plugins), which record inconsistencies observed in the wrapper's package and source artifacts.

1. **Scope the guide to a version.** The wrapper's demo docs include setup that changes with the version; the notes cite pre-`6.4.5` artifact handling as one case. Write down which version each setup step applies to. The notes advise keeping integration guides version-scoped so that an upgrade does not proceed on false assumptions.

2. **Record the toolchain constraint.** The same demo docs carry a non-Expo limitation. Keep it in the guide beside the version-conditional setup, since the notes list both under one version and toolchain caveat.

3. **Check the API reference link.** A guide copied from the package README may point to `react-native/annotated.html` as the full API list. The notes report that `modules.html` is the current typed reference entrypoint, and they treat the difference as a routing inconsistency in the documentation across versions.

4. **Verify any promise about Android events.** The wrapper's Android bridge has emitter plumbing, the machinery for sending out events, but its supported event set is empty. If the guide implies that the React Native wrapper offers the same events as the native SDK, revise it: the notes warn against assuming parity with native event coverage without custom extension.